**View details and Technical details (Claude Desktop SSH)**

**View details** is a control on the error card that Claude Desktop displays after an SSH connection fails. Selecting it shows the full error. **Technical details** is the alternative: it sits under the **Test connection** button, and opening it also reveals the complete error. What appears under **View details** can include an `ssh` command, which you can run in a terminal on your computer to see whether the connection fails outside Desktop too.